Priya leads a team that is turning a rough Claude prompt into part of a customer support product. One engineer wants to add a checklist describing a good reply, and another wants to spell out how Claude should work through the ticket. They ask her to choose.

She doesn't need to. These are the two main approaches to being specific in a prompt for Claude, and professional applications often use them together. Quality guidelines list the qualities the output should have. Process steps give Claude specific steps to follow before it produces the final response. A combined prompt looks like this:

```
Write a reply to this support ticket.

Steps:
1. List possible causes of the problem
2. Pick the most likely cause

Guidelines:
1. Keep under 200 words
2. Include one clear next action
```

The steps shape Claude's thinking, and the guidelines shape the reply.